**Postmortem (teaching scenario): the wrong comments appeared in a Claude moderation report**

*What happened.* A news site's Python job sent reader comments to `claude-haiku-4-5-20251001` through the Claude API, many comments per prompt, using Anthropic's `batch_moderate_messages` pattern. Moderators opened the report and saw harmless comments printed beside explanations that belonged to other comments.

*How the pattern identifies a comment.* The prompt wraps its inputs in XML-like tags. The `<messages>` block contains one element per comment, joined by newlines, and the `<categories>` block names one unsafe category per line. The elements come from this expression:

```python
[f"<message id={idx}>{msg}</message>" for idx, msg in enumerate(messages)]
```

An `id` is therefore a position in the list that was submitted. It has meaning only against that same list in that same order.

*Cause.* The job sorted `user_comments` after the call and before the lookup `user_comments[violation["id"]]`. The positions no longer matched.

*Fix.* The list now stays unchanged until reporting ends:

```python
response_obj = batch_moderate_messages(user_comments, unsafe_categories)
for violation in response_obj["violations"]:
    print(user_comments[violation["id"]])
    print(", ".join(violation["categories"]))
    print(violation["explanation"])
```

The loop outputs the three items that Anthropic's example reports for each violation, namely the original comment, the joined category list and the explanation.

*Second finding.* A leftover helper still read `assessment["violation"]`. That singular Boolean field belongs to the one-message format of `moderate_message_with_definitions`. A batch reply uses the plural `"violations"` key, a list of the messages found to contain violations, so the helper was removed.